# Onboarding memo: four standing rules for engineers on our EFS product

Welcome to the team. We offer Enterprise Frontier Safeguards (EFS) to our own customers, whom Anthropic's requirements call end customers. Our one product has a promptable offering and a non-promptable offering, which are the two classifications that EFS uses. Keep these rules in mind whenever you touch routing or account setup.

**Internal work and customer traffic live apart.** All end customers are served from an external organization. The organization we use internally is separate and doesn't serve them. Both of our offerings run in the same external organization, which is permitted.

**Two cloud platforms use a different boundary.** If we deploy on Amazon Bedrock, end customers are served from a separate account instead. On Claude Models on Google Cloud (Google managed), they are served from a separate project. As with the organization, promptable and non-promptable offerings can share that account or project.

**Sharing an organization doesn't mean sharing a profile.** A user profile's ID goes on each request to attribute it. On Claude Platform, our non-promptable offering uses a shared profile for most of its end customers. Requests from the promptable offering never go under a shared profile, even though both offerings ship in one product and one organization.

**Treat profile assignments as stable.** The user profile of an end customer isn't supposed to change. Should a change be needed, look up the date of the previous one first: the limit is one change in any 30-day period. If a customer's profile changed 12 days ago, for example, another change today isn't allowed.